A graduate student is building a tool to capture her research group's weekly Zoom seminars. She has a key and a secret for Zoom's meeting library and wonders how her program should present them before it tries to enter a call.

In the example from the Zoom plugin's Meeting SDK Bot (Linux) guide, the key and secret are used to generate a JWT, a token that authenticates the SDK. That token goes into the `jwt_token` field of an `AuthContext`, which is passed to `SDKAuth` on the service returned by `CreateAuthService()`:

```cpp
AuthContext authCtx;
authCtx.jwt_token = generateJWT(SDK_KEY, SDK_SECRET);

IAuthService* authService = CreateAuthService();
authService->SDKAuth(authCtx);

// Wait for auth callback...
```

After calling `SDKAuth`, the bot waits for the auth callback. This step follows SDK initialization and comes before the bot fetches meeting details and joins.